"The AI Investment Firm" is an Anthropic guide that includes event contracts among the strategies it covers. For firms in this area, it names contract resolution, cross-venue pricing, and newsflow as the places to start with Claude. The guide lists one process as distinctive to event contracts firms: reading each contract's rules and resolution source.